**Two housekeeping problems in Claude Code: I've loaded too many skills and can't tell which matter, and my subagent prompt has outgrown the command line. Any help for either?**

Claude Code 2.1.261 added something for each. For the skills, run `/skill-doctor`. The command shows which of your loaded skills go unused and what they cost in context, which gives you what you need to prune them.

For the prompt, use the `--append-subagent-system-prompt-file` flag. It reads the subagent system prompt from a file, and it was added for prompts that are too large to pass on the command line.